**Q: I'd like my dashboard to show each file's name and when it was created. Which Compliance API fields give me that, and can I count on the name always being there?**

Both values come from the Claude Compliance API's Get file metadata endpoint, `GET /v1/compliance/apps/chats/files/{claude_file_id}`. The `created_at` field is the file creation timestamp, a string in date-time format. The `filename` field is the file's display name.

```json
"filename": "quarterly_report.pdf",
"created_at": "2024-01-15T10:30:00Z"
```

You can't count on the name. `filename` is typed as string or null, and it is null when no display name is set for the file. Your dashboard needs a fallback for that case, such as showing the file's `id`. The `created_at` field is typed as a plain string.